**claude.ai: registration and chats**

claude.ai is where a Claude account is created. The steps are:

1. Go to claude.ai.
2. Select **Continue with Google** or enter your email address.
3. Follow the prompts to complete registration.

The same site is the place to start a chat or get back to earlier chats. Claude for Government users skip registration, since their agency's administrators set up access.